**How a corrected MCP tunnel value reaches added hosts**

Hosts added from the first host of a Docker Compose Claude Enterprise MCP tunnel pick up a corrected domain or ID at the moment the new, setup-issued certificate is copied to them. Three things come before that copy, in sequence: setup is rerun on the first host, the change is applied there, and every added host gets a fixed `.env`, plus a connect token when the tunnel ID has changed. For a research preview tunnel, the release must be 3.0.0 or newer.